"Once it starts, can I see anything before my functions fire?" asks a TypeScript developer reviewing a pull request for a fitness-coaching app. A colleague has replaced their hand-written Claude loop with the SDK's automatic one, and he searches the Messages API request parameters for a setting that pauses it.

No such parameter exists, because the control lives in the SDK. The tool runner (beta) yields the assistant message on each iteration before the tools run, and his code can intervene at that point. Its hooks let him inspect a tool result and stop early, modify a result before it goes back to Claude, retry a turn with changed parameters, and bound the loop with `max_iterations`. All of these are SDK helper features, not separate API parameters.

Human-in-the-loop approval is the exception: the manual loop is the recommended route for it.